A writing-coach app for first-time novelists is known for friendly, encouraging feedback. After the switch to Claude Sonnet 5, testers say the long critiques sound different from before, although the prompt is unchanged.

As with any new model, the prose style of long-form writing might shift on Claude Sonnet 5. A product that depends on a particular voice should re-evaluate its style prompts against the new baseline, meaning how Claude Sonnet 5 writes by default. For a warmer or more conversational voice, the developer can add an instruction like this:

```text
Use a warm, collaborative tone. Acknowledge the user's framing before answering.
```

The team can then generate critiques for sample chapters with Claude Sonnet 5 and compare them with the voice that users know, adjusting the style instructions where the two differ.